A retired engineer had finished all nine chapters of a prompting course and wanted to give something back, but had no bug of his own to fix and didn't know where to look.

The course was the Bedrock edition of Anthropic's Prompt Engineering Interactive Tutorial, and its contributing guidelines suggest browsing the existing issues on GitHub to find something to work on. By default the project uses GitHub's default issue labels: enhancement, bug, duplicate, help wanted, invalid, question and wontfix. Of these, the guidelines single out issues marked 'help wanted' as a great place to start. He can go to the issue tracker, look for issues that carry that label, and pick one that matches his skills.